Five specialized Voyage AI embedding models sit alongside the general-purpose ones, each recommended for particular content or a particular retrieval style:

- `voyage-code-4` is for code retrieval and agentic coding.
- `voyage-finance-2` is for finance-related tasks.
- `voyage-law-2` is for legal tasks.
- `voyage-multimodal-3.5` is for text, images and video.
- `voyage-context-4` is for chunk-level and document-level retrieval.

Voyage AI by MongoDB is one embeddings provider usable with Claude applications, as Anthropic has no embedding model.